While writing an onboarding guide for his team, Gareth browses the Zoom plugin's `skills/` folder and finds names like `plan-zoom-product`. He is about to list them as commands for colleagues to type.

He should leave them out. The Zoom plugin for Claude, in `anthropics/knowledge-work-plugins`, keeps these as internal routing skills. Its README says they remain in the plugin as automatic routing helpers but are no longer part of the public slash-command surface. They include `plan-zoom-product`, `plan-zoom-integration`, `choose-zoom-approach`, `design-mcp-workflow` and `debug-zoom-integration`.

One pair is easy to confuse. `debug-zoom-integration` is an internal routing skill, while `/debug-zoom` is the public slash workflow for triaging a broken integration. Gareth's guide should name the public one.